The reviewer service in the openshell-policy quickstart (anthropics/claude-quickstarts, using NVIDIA OpenShell sandboxes) answers the network rules that blocked agents propose. In the Run phase, which is production, it is optional. If it is not running, a proposal waits unanswered, because the gateway is set never to approve by itself. If it is running, the agent is told no at once and the circuit breaker works.